**Getting notified when a Managed Agents session hits its budget or ends**

New to Claude Managed Agents here. I'd like an alert when a session uses up its budget, and another when a session terminates. What should I listen for?

**Answer:** Claude Managed Agents (beta) has a separate webhook for each case:

- `session.budget_reached` tells you that a session reached a budget.
- `session.status_terminated` tells you that a session terminated.

Subscribe to both, and verify the signature on each delivery. Don't confuse either one with `session.status_idled`, the webhook that fires whenever a session goes idle.

When you set the budget itself, remember that its amount is expressed in cents, so "500" means $5.